Four tool names appear under the Tools heading for the integration that lets people manage PubMatic campaigns, deals, reporting, and inventory from Claude. Two begin with the word deal: `deal_management` and `deal_troubleshooting`. The remaining pair are `publisher_reporting` and `sites_and_adtags`. Whether a tool is visible to a user is determined by the entitlements of the authenticated PubMatic account. These four names come from the Claude marketplace listing for the PubMatic MCP (Model Context Protocol) connector.